**`capabilities.server_tools` in the Claude Models API**

`capabilities.server_tools` describes a model's support for two server tools in the Claude Models API: web search and code execution. Its own `supported` boolean is true when the model supports at least one of the two. The nested entries `web_search` and `code_execution` are each true when the model supports at least one version of that tool, not necessarily every version. A supported tool can still be rejected for an organization, for example when an admin has turned web search off.